**Starting the warmup exercise from the command line**

To launch the exercise that bridges the guided demo and the main breakouts in Anthropic's agent-sdk-workshop repository, call the `./workshop` command with the word `breakout` followed by the exercise's name. For "Warmup — The Bridge", the breakout-style version of the company-briefing agent, that name is `00-warmup`, so the full command line reads:

```bash
./workshop breakout 00-warmup
```